Lena, a release engineer, gets a one-line reply from her admin: "All set." She'd like proof before she schedules anything in the incident channel.

Anthropic's On-Call Kit gives two checks for Claude Tag (@Claude in Slack) in TAG-SETUP.md, both run from the on-call channel:

```
@Claude what can you access from this channel?
@Claude read ONCALL.md from {{repo}}
```

The first should return a list matching what the admin attached. In the second, `{{repo}}` is the team's repo. If Claude can read it, the kit's Phase 4 gate passes and routines can be installed.

A failure on either check means that the access bundle, Claude Tag's service-account credentials, is missing that piece. Lena should then send the admin the specific gap, such as the repo that couldn't be read, and not the whole checklist again.